**Finding logs, editing apps and creating apps on Zoom's portal**

To view the API and webhook logs for a Zoom integration, a developer opens **Logs** in the Zoom App Marketplace portal. Editing an app that already exists is done under **Manage**, while a new app begins at **Build App**. All three entries sit in the portal's Develop area, as laid out by the Marketplace reference of the Zoom plugin, the partner-built Claude plugin in Anthropic's `knowledge-work-plugins` GitHub repository.